# Design note: where model usage changed in Claude Desktop v19.56994.1

Several third-party (3P) deployment changes in Claude Desktop v19.56994.1 (2026-12-22) affected how much the app sends to a model, and one helped people see their limits.

**Larger browser pictures.** Where `builtinBrowserEnabled` is on, the pictures that Claude takes of pages in the built-in browser became larger, so that Claude reads small text better. The cost falls on wide pages, whose pictures use more tokens, and the model provider bills those tokens.

**Replies during work.** A message sent in the Code tab while Claude works began to get a brief answer, at the price of one more model call per message. The same item let a session open in its own window, with a sidebar and split view.

**Live artifacts.** A live artifact's page stopped asking before its first use of Claude. Its requests count toward the organization's usage, although the app still limits how many it sends. An admin who wants no such requests sets `artifactsClaudeEnabled` to `false`.

**Experimental betas.** On Amazon Bedrock and Vertex AI with a base URL at Amazon's or Google's own host, such as a VPC endpoint, Claude Code's tool search and other experimental betas were turned on, matching setups without a base URL. Bedrock also got shorter long pauses from this. Setting `toolSearchEnabled` to `false` turns the betas off.

**Visible limits.** Settings > Usage gained each person's own limits at the model gateway, along with a notice near a limit. This applies where people sign in through the identity provider or a credential helper, and only if the gateway answers `GET /api/oauth/usage`.